**Q: My type hints use the Anthropic SDK's `ProxiesTypes` and `AsyncTransport`, and both break on 1.x. Where did they go?**

Use their `httpx2` names. The `anthropic` Python SDK 1.x runs on `httpx2`, the maintained fork of `httpx`, and `Transport`, `AsyncTransport` and `ProxiesTypes` all give way to the names from that package. If this makes your code import `httpx2` directly, declare `httpx2>=2.0` as a dependency.

Two more names were replaced in the same upgrade, so search for them while you are there:

| 0.x name | 1.x replacement |
|---|---|
| `BetaBase64PDFBlockParam` | `BetaRequestDocumentBlockParam` |
| `READ_MAX_BYTES` | `DEFAULT_MAX_FILE_BYTES` |

With 1.x installed, a type checker such as `mypy` or `pyright` is a good cross-check, since nearly every missed call site shows up as a type error.